A background shell loop rewrites a token file throughout an hour-long GitHub Actions job at a freight-quote marketplace, and the engineers would like to delete it. They run two scripts against the Claude API, one in Python and one in Java.

The loop exists because of Workload Identity Federation (WIF): the Anthropic SDK swaps a GitHub-issued identity token for a short-lived Anthropic access token and rereads `ANTHROPIC_IDENTITY_TOKEN_FILE` at every refresh, while each GitHub token lasts roughly 5 minutes.

The alternative to the file path is a token provider passed to the SDK. The provider calls `ACTIONS_ID_TOKEN_REQUEST_URL` directly, an endpoint that stays valid for the whole job, so no file has to be kept current. This option is not available in Java. The Python script can switch to a provider, and the Java script keeps using the file, with the fetch rerun periodically or looped in the background.